**Decision Guide: Ask the AI, or Answer for Yourself?**

A student planning a career with Claude or another AI has to decide which questions to hand over and which to keep. Claude Academy's lesson "AI in career planning," from the AI Fluency for Students course, offers a rule: AI excels at research, brainstorming and practice, while the strategy must be driven by the student.

**First, identify the area you are working in.**

| Area | The AI's part | Your part |
|---|---|---|
| Career mapping | Provides information | Provide self-knowledge and values |
| Skill building | Acts as a coach | Develop specific capabilities |
| Job searching | Helps with research and practice | Maintain authenticity |

**If the question is about the working world, ask the AI to help research it.** Which careers apply skills like those of your major in different ways? Which roles are emerging in your field over the next 5-10 years? How do real salaries progress, and how strong is job market demand, in the locations you are targeting? What are the roles you are considering like day to day? By which different paths have people reached the positions that interest you?

**If the question is about you, have the AI ask it and give the answer yourself.** The lesson's self-reflection topics are what energizes you versus what drains you, your values and how careers might align with them, and how you define success apart from job titles. They also include the trade-offs you are willing to make, such as salary against flexibility or stability against growth, and the difference between skills you genuinely enjoy using and skills you merely happen to have.